Release notes written in Markdown (.md) and a product list exported as .csv have something in common: both are plain text as they stand. Files like these can be uploaded for use with the Claude API, for example as sources for citations, which return the passages supporting Claude's claims. The upload should declare its content type explicitly, and the value to declare is `text/plain`.